To hold a Claude Managed Agents session on one specific state of an agent, have the session name a version in addition to the agent's ID. With the ID alone, it uses the latest version. This choice matters with the Anthropic Terraform provider because any apply that modifies the agent publishes another version. The number is exposed as the agent's `version` attribute, whose first value is 1 and which goes up with each such apply.